**Q: Ruby SDK. After `next_message` returns, do I still need to store the tool output?**

No. With the Claude API's Ruby SDK tool runner (beta), `next_message` steps the loop once, and the assistant message and tool result for that turn are already appended when it returns. That makes the gap between turns a place to adjust things. Use `feed_messages` to inject follow-up messages (it takes a splat, not an array), and `runner.params.update(...)` to change request parameters in place. For a `runner` created with `client.beta.messages.tool_runner`:

```ruby
message = runner.next_message
puts message.content

runner.feed_messages({role: "user", content: "Also check Miami."})
runner.params.update(max_tokens: 2048)

runner.run_until_finished
```